Before promising her leadership a breakdown of what each team does with Claude and what it costs, a systems administrator at a manufacturer wants to check that her company's setup can produce one at all.

The breakdown would come from smart reports, a Claude Enterprise feature that groups a team's work into workstreams with spend, deliverables and points of friction. Although Anthropic announced the feature as generally available, its changelog names three setups where smart reports aren't currently available: customer-managed encryption keys, a HIPAA configuration, or a hybrid deployment. Any one of the three is enough to rule them out for now. The administrator should confirm that none of them applies to her organization's Claude Enterprise account before she commits to delivering the report.